**Found what looks like a bug in the Claude Rust library. Where do I report it, and is there a different place for questions?**

Both go to the same place. The Anthropic Rust SDK, published as the `anthropic` crate and currently in beta, lives in the GitHub repository `anthropics/anthropic-sdk-rust`. Open an issue there:

https://github.com/anthropics/anthropic-sdk-rust/issues

GitHub issues on that repository take bug reports, questions, and suggestions alike, so an idea for improving the SDK is as suitable as a defect. The repository itself is at https://github.com/anthropics/anthropic-sdk-rust, and if you want to look something up before asking, the crate's reference is at https://docs.rs/anthropic.